The network link at a remote mining-equipment telemetry office drops now and then, and the hourly check of access records sometimes quits partway. The technician fears that each interruption throws away earlier work.

It does not. `axt-verify`, the open-source verifier for Claude Platform's Access Transparency transparency log (beta), ends with exit status `3` when a run could not complete. Causes include network errors, rate limiting or server errors that outlasted its retries, and an unexpected response. With the `run` command, whatever was already verified is saved to the state file, so the remedy is to run it again:

```bash
axt-verify --org 25f6429a-3293-49bf-afed-cb312911554b \
  --state /var/lib/axt-verify/25f6429a-3293-49bf-afed-cb312911554b.state \
  run
```

Retrying has a limit. Once a run has succeeded at least once, an exit status `3` that persists should be escalated.